A new data analyst at a plant pulls four exports covering one machine stoppage and finds four different times for it. The time-alignment reference of the `root-cause-capa` skill, part of Anthropic's Claude for Manufacturing plugin, says to expect this: four systems recording the same event will disagree about when it happened. It describes how each one usually records time.

The historian often uses UTC, is often zone-naive (its timestamps carry no timezone), and samples at high frequency. The MES usually records local plant time, attributed to a shift rather than a clock. The ERP uses local time but posts at transaction time rather than event time. The maintenance system holds whatever time the technician got round to entering the record, which may be hours later or the next morning. The analyst has to reconcile these four conventions before comparing events across the exports.